**Claude Agent SDK migration for TypeScript and JavaScript projects**

Migrating a TypeScript or JavaScript project from the Claude Code SDK to the Claude Agent SDK takes five steps. First, uninstall the old package. Second, install the new one. Third, update the imports. Fourth, update `package.json` if the old name is still listed there. Fifth, review the breaking changes that v0.1.0 introduced and make any code changes that they require. The first two steps are these commands, run in order:

```bash
npm uninstall @anthropic-ai/claude-code
npm install @anthropic-ai/claude-agent-sdk
```